When a builder wonders how to get requirements and intent across to AI without ambiguity, the question concerns two things: stating the need itself, and stating the approach the AI should take. Clear communication of both is one of four competencies taught in Claude Academy's AI Fluency for Builders course. The 4D Framework for AI Fluency calls that competency Description.